**Getting a wrapped background service after editing settings**

Correcting the launcher path in the `env` block of Claude Code settings is the first of two steps in repairing `CLAUDE_CODE_PROCESS_WRAPPER`, the environment variable that names a launcher executable. The background service that hosts background sessions also needs a restart, so that the next dispatch brings up a service running through the launcher. The command for that second step is `claude daemon stop --any`.